**I'd like to remove one bad version of a plugin in our Claude Enterprise org. Is the delete endpoint the way, and can I restore afterward if I slip up?**

No on both counts. The Plugins API cannot delete a single version, and a delete is irreversible. `DELETE /v1/organizations/plugins/{plugin_id}` permanently removes the whole plugin with every version and their files. It needs an Enterprise Admin API key with `write:plugins`. In the Anthropic Python SDK:

```python
client = anthropic.Anthropic()

deleted_plugin = client.organization.plugins.delete("plugin_01Hq3vX8kZcN2mB7pR4tY9wL")
print(f"plugin_id: {deleted_plugin.plugin_id}")
```

The response has type `plugin_deleted` and carries `plugin_id` and `id`. To stop serving a bad build of an organization-owned plugin, change its served version with `POST /v1/organizations/plugins/{plugin_id}`, which also pins the plugin.